Before creating Zoom accounts for a batch of new tutors, Olu, who runs operations at an online school, wants to check their email addresses. He has no user IDs for them yet, and most calls he has seen require one in the address.

Several endpoints in the Zoom Users API take no user ID in the path, according to the reference in the Zoom plugin from Anthropic's knowledge-work-plugins repository. GET `/users/email` checks a user email and has the operation ID `userEmail`, which fits Olu's first step. GET `/users/vanity_name` checks a user's PM room (`userVanityName`). GET `/users/summary` gets the user summary (`userSummary`). The POST among these, `/users/features`, bulk-updates features for users (`bulkUpdateFeature`), which Olu could use once the tutors exist. All paths follow the base URL `https://api.zoom.us/v2`.